One helper function at an HR-software company decides whether Claude declined a request. It works for the chat widget, which calls the Messages API, yet never fires for the onboarding agent, which runs on Claude Managed Agents.

The two products report refusals in different shapes. A Messages API refusal is a 200 response whose `stop_reason` is the string `"refusal"`. In Claude Managed Agents the `session.status_idle` event reports the refusal, and the value sits one level down, in `stop_reason.type` or `stop_details.type`. A match in either field counts. The company needs two checks, shown here in Python on parsed JSON:

```python
def message_refused(message):
    return message["stop_reason"] == "refusal"

def agent_turn_refused(stop_reason, stop_details):
    return (stop_reason["type"] == "refusal"
            or (stop_details is not None
                and stop_details["type"] == "refusal"))
```

The second function allows for `stop_details` being `null`, its value on Managed Agents turns that weren't refused.